Egress substitution is how Claude Managed Agents delivers an `environment_variable` vault credential: the real secret replaces an opaque placeholder after the request leaves the sandbox, never inside it. A client that validates the credential's format locally before making a network request therefore inspects the placeholder. A CLI that checks whether the key starts with `sk-`, for example, may fail at startup.